**Q: After moving from Claude Opus 4.6 to Claude Opus 4.7 with the same `medium` setting, the model does just what I ask and stops. It used to throw in extras. Did I break something?**

Nothing is broken. Claude Opus 4.7 follows the effort level, the `output_config.effort` value that controls token spending, more strictly than Claude Opus 4.6 does. The difference shows most at `low` and `medium`, and you're running at one of those.

At the lower levels, Claude Opus 4.7 limits its work to the scope of the request and doesn't go beyond it. So an identical effort value can behave differently across the two models. If there are extras you depend on, list them in your request so that they become part of what was asked.